**I don't use gcloud at all. Can you walk me through sharing my Cloud KMS key with Anthropic by clicking through the console?**

The Google Cloud console covers the whole grant for a Claude customer-managed encryption key (CMEK):

1. On the key ring details page, select the checkbox beside the key.
2. Open the **Permissions** panel and click **Grant access**.
3. Confirm that **Resource** shows the key, not the key ring or the project.
4. Under **New principals**, enter `anthropic-cmek-client-us@gcp-anthropic-cmek-clients.iam.gserviceaccount.com`. This is Anthropic's service account; never use an address sent by email or chat.
5. For **Role**, choose Cloud KMS CryptoKey Encrypter/Decrypter.
6. Click **Add another role** and choose **Cloud KMS Viewer**.
7. Click **Save**.